A freelance developer inherits a dog-walking marketplace's messaging assistant. A config file lists per-minute Claude API ceilings with a comment dated last year, and nobody knows whether the numbers still hold. She also wants a setup script to cap the staging workspace.

Organizations can move to a higher usage tier over time, so copied numbers may go stale. The organization's current limits appear on the Rate limits page of the Claude Console at `platform.claude.com/spending/rate-limits`, which is the quickest way to check the config file by eye.

For work done in code, Claude Platform offers the Rate Limits API. It reads an organization's limits, so the assistant can load them instead of relying on hard-coded values, and it sets workspace limits, which covers the staging cap in her setup script.